Mei is writing a small helper for her game studio's tooling. The helper should adjust the permissions of an automated account, and she first assumes that identifying the account is enough.

In the Claude API, the Update Service Account Workspace Member endpoint changes a role within one particular workspace, so the URL has to identify two things. Both are string path parameters: `workspace_id` is the ID of the workspace, and `service_account_id` is the ID of the service account.

```
https://api.anthropic.com/v1/organizations/workspaces/$WORKSPACE_ID/service_accounts/$SERVICE_ACCOUNT_ID
```

The workspace ID follows `/workspaces/` and the service account ID follows `/service_accounts/`. Mei's helper therefore accepts both IDs, builds this URL, sends a `POST` with `workspace_role` in the body, and authenticates with an OAuth access token that has the `org:admin` scope.